**`bash_code_execution_result`, the middle layer**

`bash_code_execution_result` is the content type that sits between the outer result block and the file references in a Claude Messages API response that used Agent Skills. Its parent is a `bash_code_execution_tool_result` block. Its own `content` list holds `bash_code_execution_output` blocks, each with a `file_id` for a generated file. In the Python SDK:

```python
for item in response.content:
    if item.type == "bash_code_execution_tool_result":
        content_item = item.content
        if content_item.type == "bash_code_execution_result":
            for file in content_item.content:
                print(file.file_id)
```